# How to upload, test and promote plugin builds with the Plugins API

These steps apply to an organization-owned plugin in a `manual` marketplace (one that takes uploads) in a Claude Enterprise organization. They use an Enterprise Admin API key; `POST` endpoints accept the `write:plugins` scope.

**1. Pin the plugin before uploading.** Set `served_version_id`, the pointer to the version members receive, to the current version:

```http
POST /v1/organizations/plugins/{plugin_id}
```

This step matters when content scanning, an organization setting in claude.ai, is on. API uploads never wait for their scan, which runs in the background. An upload that becomes the served version takes the plugin away from members until its `content_scan` shows `completed` with `pass` or `warn`, and no older version fills in. Pinning keeps members on the current version, but a pin is irreversible.

**2. Upload the build.**

```http
POST /v1/organizations/plugins/{plugin_id}/versions
```

On a pinned plugin the build is stored and `latest_version_id` advances. It stays unserved until someone chooses it, and the same holds for versions stored by a Git synchronization.

**3. Test the build, then promote it.** Send the request from step 1 with the new version as `served_version_id`.

**4. Set the served version on every run.** Do this even when the version you want is already being served. No field reveals whether the pin was last set through the API or in claude.ai, and the two behave differently when an administrator saves a version in claude.ai. Every successful request records the pin as set through the API and cancels any wait, meaning a stored version that is waiting for its scan before being served.

**5. Reverse a bad release with the same call.** Point `served_version_id` at an earlier version to roll back, and at a later one to roll forward.